**CloudTrail as the last resort for a failed CMEK attach**

CloudTrail, in the AWS account that holds the key, is where to look when a customer-managed encryption key (CMEK) still won't attach on Claude Platform on AWS after you've checked the key policy, key state, location and permissions. Find the denied `kms:` event. It shows the calling principal, and for cryptographic calls it also shows the encryption context. Correct the cause it reveals and click **Save** again.